After a meeting, the action items in the notes may need to become Jira tickets that are assigned. Claude Code users with the Atlassian MCP plugin from the Claude marketplace have a skill that pulls out those action items and creates the assigned tickets. The skill is named:

```
/capture-tasks-from-meeting-notes
```